A technician at a managed services shop, Ravi, has a dashboard that displays a client's Zoom Phone firmware update rules. The client asks him to add a panel showing which firmware versions can be updated. His app already holds the rule scopes, and he wonders if they reach that far.

A different scope is required. Scopes are the OAuth permission strings tied to API endpoints, and the granular OAuth scopes reference in the Zoom plugin for Claude assigns "List updatable firmwares" one of these:

```
phone:read:list_firmwares:admin
phone:read:list_firmwares:master
```

The endpoint sits in the Firmware Update Rules group, yet its scope is separate from the rule scopes such as `phone:read:list_firmware_update_rules:admin` and `phone:read:firmware_update_rule:admin`. Ravi adds `phone:read:list_firmwares` with the `:admin` or `:master` ending for the new panel and keeps the rule scopes for the existing one.